A retired accountant who manages his own savings had grown tired of price charts that showed him a number and nothing about the people behind it. He wanted to ask Claude, in plain language, what the strongest traders and the biggest accounts were doing in Bitcoin, ETH and the S&P 500.

He found Coinversa Pulse, a plugin listed in the Claude marketplace. It supplies live crypto, stock, gold and oil trading data from Hyperliquid, the venue where these markets are traded, so that a user can see what the best traders and whales are doing. He added it with the listing's "Add to Claude" button and signed in to a free Coinversa account, which the plugin requires. The listing describes the plugin as market data and analytics only, not investment advice.